**Turns without generator state in the TypeScript Agent SDK**

Writing async generators, tracking their state across turns and deciding when to yield were the chores that one experimental design in the TypeScript Agent SDK set out to eliminate. In that design, a turn consisted of calling `send()` and then reading `stream()`, as a separate cycle each time. It was called the V2 session API. It is unsupported today and has been absent from the SDK since version 0.3.142.